GitHub's MCP server is reached at `https://api.githubcopilot.com/mcp/` in the Go SDK example of MCP integration for Claude Managed Agents. That URL is registered under the short name `github`, and the model is set by passing `claude-opus-5-6` inside an `anthropic.BetaManagedAgentsModelConfigParams` value. Sent through the beta call `client.Beta.Agents.New`, these settings produce the agent named "GitHub Assistant". No token is included, since authentication for the server is stored in a vault.

```go
agent, err := client.Beta.Agents.New(ctx, anthropic.BetaAgentNewParams{
    Name:  "GitHub Assistant",
    Model: anthropic.BetaManagedAgentsModelConfigParams{ID: "claude-opus-5-6"},
    MCPServers: []anthropic.BetaManagedAgentsURLMCPServerParams{
        {Name: "github", URL: "https://api.githubcopilot.com/mcp/"},
    },
    Tools: []anthropic.BetaAgentNewParamsToolUnion{
        {OfMCPToolset: &anthropic.BetaManagedAgentsMCPToolsetParams{MCPServerName: "github"}},
    },
})
```